**The `archive_old_newsletters` action template**

`archive-old-newsletters.ts`, with the id `archive_old_newsletters`, is an example TypeScript action template (a `config` plus a `handler` function) in the email-agent demo of `claude-agent-sdk-demos`. It archives newsletters from TechCrunch, Morning Brew and Hacker News. Its only parameter is the optional number `daysOld`, which defaults to 30 in the schema. The handler applies the same default with `const { daysOld = 30 } = params`.

```typescript
parameterSchema: {
  type: "object",
  properties: {
    daysOld: {
      type: "number",
      description: "Archive newsletters older than this many days",
      default: 30
    }
  },
  required: []
}
```